**To stop tracing our load-test calls to Claude, must I drop the `AddSource` line?**

*The same C# process also makes Claude API calls that I do want traced.*

Keep the `AddSource("com.anthropic.sdk.csharp*")` line on your OpenTelemetry tracer provider. The Anthropic C# SDK has a per-client switch: setting the `OpenTelemetry` property to `false` when you create an `AnthropicClient` turns spans off for that one client.

```csharp
AnthropicClient client = new();
AnthropicClient quietClient = new() { OpenTelemetry = false };

await client.Messages.Create(parameters);        // traced
await quietClient.Messages.Create(parameters);   // spans off
```

Send the load-test traffic through `quietClient` and everything else through `client`. The setting applies only to the client that it is set on, so `client` keeps sending its spans to the provider.